**Porting a local scraper into an Agent Skill. It downloads pages and grabs missing libraries on the fly. Will it work as is?**

It won't. Agent Skills used through the Claude API run inside the code execution container, which has three limitations:

- **No network access.** Scripts can't make external API calls, so the downloading step fails.
- **No runtime package installation.** Only the container's pre-installed packages are available, so on-the-fly installs are out.
- **Isolation.** A request gets a fresh container unless it specifies the ID of an existing one.

Rework the Skill so its scripts depend only on pre-installed packages and need nothing from the network. The code execution tool's documentation lists which packages are available.